**How long do I wait between detaching an S3 bucket and deleting its EFS storage destination?**

*Claude Platform. Just tell me what to watch.*

Watch the `slab/` and `media/` prefixes. For an Enterprise Frontier Safeguards (EFS, beta) Amazon S3 bucket on Claude Platform, both have to be empty before you delete the storage destination. Check them in two places: at the top of the bucket and under `safeguards-data/`.

Most of what they hold leaves by itself a few days after the retention period ends for the last data that was sent to the bucket. Delete nothing before that point. An early delete loses data, and Anthropic gives you no warning that it happened. The destination delete itself also requires that Anthropic's records show your organization uses Claude for internal tools alone.